An AI diligence statement discloses how AI tools such as Claude were involved in professional work and commits the author to responsibility for the output. AI use at work is becoming common, while the norms for disclosing it are still forming. In many fields, transparency about AI involvement is increasingly expected or required, especially in regulated industries like life sciences, finance, and education.